`variant_count_confirmed` is a field on the variant manifest, the record of a CAD variant run in Anthropic's Claude for Manufacturing plugin. It records that the engineer confirmed the variant count before generation. The design-space-explore skill treats confirmation as a hard precondition, so the field is always `true` on any manifest that skill produces. It can read `false` only on a hand-authored manifest that was never routed through design-space-explore. The consuming skill, `trade-study-report`, therefore still has to check the field rather than assume its value.